The Sources block is how the review-reputation skill in Anthropic's Small Business plugin tells Claude to end every run. It gives counts, names the connector that was actually read on each line, and names failures or caveats. Part of the skill's example looks like this:

```
Sources pulled — Apr 28 to Jul 27

  Google reviews (export)      14
  Yelp (web, partial)           6   — page shows most recent only
  HubSpot tickets               0
```

The skill's reason is that a missing input looks exactly like one with nothing bad in it unless it is named.